Unsure which Claude model a new project should begin with? For most workloads the answer is the one intended for long-running agentic coding and knowledge work, Claude Opus 5.6. Two situations point to a different choice: work that involves demanding reasoning or long-horizon agentic tasks, and evals that keep missing the target after effort on Opus 5.6 has been raised. Either one calls for Claude Fable 5.2. Where zero data retention is in use, the data retention requirements need checking before Opus 5.6 or Fable 5.2 is adopted.